**Worked example: following a custom tool call through a Claude Managed Agents trace**

An application handles `POST /chat` by messaging a Managed Agents session that has a custom tool named `list_issues`. A custom tool is one that your application runs. Both Anthropic SDK tracing and Claude API tracing with OpenTelemetry are on, and content is exported in Full content mode, which puts prompts and responses on spans (the steps of a trace).

1. The application starts the SDK's session tool runner. The spans `anthropic.sessions.events.stream` and `anthropic.sessions.events.list` record it streaming and listing session events. Each is an SDK CLIENT span whose child is an identically named API SERVER span.
2. The user's message goes out through `sessions.events.send`. The server span `anthropic.sessions.events.send` becomes the parent of the first `anthropic.session.turn` span, which continues after the server span has closed.
3. During that turn the API runs `bash`. Opening the `anthropic.tool_use bash` span shows the arguments in `gen_ai.tool.call.arguments` and the result in `anthropic.tool_result.content`.
4. The model asks to use `list_issues`, and the turn span closes with the stop reason `requires_action`.
5. The session tool runner executes the tool, recorded as `anthropic.custom_tool_use list_issues`.
6. A second `sessions.events.send` call delivers the tool result, and a new `anthropic.session.turn` span begins under that request's server span.

One user message has therefore produced two consecutive turns, split at the custom tool call. Their content lines up with that split. A turn span's `gen_ai.output.messages` holds the agent's messages, tool uses, and tool results, and its `gen_ai.input.messages` holds what came in, including your messages and the tool results that you sent.